**We're a big organization just getting going with AI. I assumed someone from a healthcare company like Epic would tell us to add more approval steps first. Isn't that what Seth Hain recommended?**

No. When Seth Hain, SVP of R&D at Epic, gave advice to enterprise leaders starting with AI at Anthropic's "The Briefing: Enterprise Agents," his second point was to look closely at governance processes and make sure they contain no unnecessary roadblocks. His first point was that leaders should spend time with AI themselves, at work and personally. He summed up both pieces of advice in one sentence: "Start with leadership, and open the door to exploration." His target was unnecessary roadblocks. Elsewhere in the conversation he said organizations need to evaluate AI before production and monitor it on an ongoing basis.